Qt Development Skills is a plugin listed in the Claude marketplace. It supplies agentic engineering skills for Qt software development, and the listing names three areas among them: reviewing Qt C++/QML code, writing QML code, and documenting Qt C++/QML code. The listing attaches a warning to these skills, stating "These skills use AI and can make mistakes" and asking that the output always be double-checked carefully.